**Test plan: refusal paths in a Claude Managed Agents integration**

These cases exercise what an application does when a tool call does not simply execute. The agent under test has tools on `auto`, where the server evaluates each call, and on `always_ask`, where each call waits for a `user.tool_confirmation` event from the client.

**Case 1: the server rates a call high-risk.** Expected: the tool does not run, and the agent receives an error result, `is_error: true`, reading `Permission to use {tool_name} has been denied.` The session carries on, so the test fails if the application marks the job as ended at this point.

**Case 2: the client tries to approve the call from case 1.** Expected: a 400. Confirmations are accepted only where the event's `evaluated_permission` is `"ask"`, and an `auto` denial is final from the client's side.

**Case 3: a reviewer rejects a waiting call and suggests an alternative.** Send:

```json
{ "type": "user.tool_confirmation", "tool_use_id": "sevt_def456", "result": "deny", "deny_message": "Read .env.example instead" }
```

Expected: the agent gets the `deny_message` text as the rejected tool's result, which lets it adjust its approach.

**Case 4: a rejection with no explanation.** Repeat case 3 without `deny_message`. Expected: the event is valid, because the field is optional.

**Case 5: a confirmation is needed while async tools are in use.** Expected: only the call that asks for confirmation waits. The `session.status_idle` event might not be emitted, so the test asserts that the reviewer is still prompted when it is absent, and it does not assert that the event arrives.